**Q: I figured fast mode rates only touch the primary model, and a fallback attempt always gets regular pricing. True?**

No. In server-side fallback, the beta feature on the Claude API and Claude Models on Google Cloud (Anthropic managed) that retries a refused request on another model, any attempt that runs in fast mode follows fast mode pricing. That includes an attempt by a fallback model.

If you want a particular fallback model billed at standard rates, set `speed` to `null` on its entry in `fallbacks`. That attempt then runs at standard speed and standard prices. Server-side fallback itself adds no charge, so the attempt's cost comes from the model that ran it and whether it ran in fast mode.